**Decision guide: Project, Skill or connector in Claude?**

Three features of the Claude apps extend what Claude can do. A Project stores knowledge for Claude to consult, a Skill is a package of instructions, scripts and resources that teaches Claude a task, and a connector extends Claude's reach to the tools where work takes place. The questions below point to the right one.

**Does Claude need background that lasts?** Choose a Project. Projects suit long-term context, reference materials and collaboration within a team. Typical examples are a customer hub, a research buddy and a feedback generator.

**Should Claude carry out a task the same way every time?** Choose a Skill. Repeatable workflows, multi-step tasks and consistent methodology are where Skills fit best. Blog drafting, PDF creation and process guidelines, such as brand or legal guidelines, are representative uses. Skills work on all plans as long as Code execution and file creation is enabled. Since a Skill can contain executable code, custom Skills should come only from trusted sources.

**Should Claude gather information or act inside a tool?** Look at connectors. They make information gathering seamless, and they can let Claude perform actions directly in the tools where a person's work is happening.

| Need | Feature |
|---|---|
| Keep customer information in one hub | Project |
| Give a team reference materials to collaborate around | Project |
| Apply brand or legal process guidelines | Skill |
| Draft blog posts by a consistent method | Skill |
| Produce a PDF | Skill |
| Take an action inside a work tool | Connector |